**MCP tunnels on Claude Platform: data handling at a glance**

An MCP tunnel links a Claude Platform workspace to Model Context Protocol (MCP) servers kept inside a private network. Two data handling programs are listed for this research preview feature, and it qualifies for neither of them.

| Program | Status for MCP tunnels |
| --- | --- |
| Zero data retention (ZDR) | Not eligible |
| HIPAA | Not eligible |

Both rows apply to one endpoint on the Claude API, `/v1/tunnels`.